**Identifying the Excel skill in a request**

Three fields identify a skill in a beta Messages API request made with the Anthropic Python SDK: `type`, `skill_id` and `version`. For Claude's Excel skill, the October 15, 2025 Claude Cookbook notebook "Claude Skills for financial applications" fills them with `anthropic`, `xlsx` and `latest`:

```python
skills = [{"type": "anthropic", "skill_id": "xlsx", "version": "latest"}]
```

Such dicts are collected in a list. The list reaches `client.beta.messages.create` as `container={"skills": skills}`, so the place for Skills is the `container` parameter, while `tools` holds the code execution tool.